CrowdStrike Falcon Fusion, a Claude marketplace plugin that builds Falcon Fusion workflows, supports schemaless event queries written in CQL/FQL. It also handles loop and conditional patterns in workflows. In addition, the plugin works with Falcon Next-Gen SIEM lookup files, which provide threat hunting enrichment via CQL `match()` queries.